**Can this user buy usage credits? Reading a credits-required rejection in the TypeScript Agent SDK**

After a claude.ai subscription exhausts its included usage, a Claude Agent SDK app may want two answers: whether the authenticated user is able to buy credits for the account, and whether the account has a saved payment method. Claude Code v2.1.181 or later supplies them on `SDKRateLimitEvent`, as `canUserPurchaseCredits` and `hasChargeableSavedPaymentMethod` respectively. Check `errorCode` first, since any rate-limit event other than a credits-required rejection omits it and both booleans.

```typescript
if (message.type === "rate_limit_event") {
  const info = message.rate_limit_info;
  if (info.errorCode === "credits_required") {
    console.log(info.canUserPurchaseCredits, info.hasChargeableSavedPaymentMethod);
  }
}
```